Lena's booking platform stores each customer as one flat record with a name, country, signup date and internal key. When she registers these customers with Anthropic, her first draft copies everything into a single flat JSON object.

The Claude API's beta Create User Profile endpoint (`POST /v1/user_profiles`) expects two levels. `name` and `metadata` sit at the top, while account status, country, entity type, onboarding time and the platform's own reference belong inside `external_user_details`:

```json
{
  "external_user_details": {
    "account_status": "active",
    "country": "US",
    "entity_type": "business",
    "onboarded_at": "2024-11-02T08:15:00Z",
    "reference_id": "user_12345"
  },
  "metadata": {},
  "name": "Example User"
}
```

Every field in `external_user_details` is optional. The object is not accepted under the legacy `user-profiles-2026-03-24` and `user-profiles-2026-08-18` beta headers, which take a top-level `external_id` instead (plus `external_user_onboarded_at` under the later one).